**Q: I keep reading about elicitation in MCP, but it's all a bit abstract for me. What does it look like in something realistic, say a travel app?**

Final booking approval is a typical case. Elicitation is the Model Context Protocol (MCP) feature that lets a server request information from the user during an interaction. Suppose a user has picked a vacation package to Barcelona. Before proceeding, the travel booking server sends a structured request with the trip summary: Barcelona flights June 15-22, beachfront hotel, total $3,000. The same request includes fields for preferences such as seat selection, room type, or travel insurance.

As the booking progresses, the server can elicit the contact information needed to complete the reservation. It might ask for traveler details for the flights, special requests for the hotel, or emergency contact information.